**Why 914400 everywhere in the ppt-template-creator code?**

That number is the divisor for converting to inches. The python-pptx analysis code in the ppt-template-creator skill, from Anthropic's anthropics/financial-services repository, divides both slide dimensions and placeholder measurements by 914400 so that they are reported in inches:

```python
print(f"Dimensions: {prs.slide_width/914400:.2f}\" x {prs.slide_height/914400:.2f}\"")

left = ph.left / 914400
top = ph.top / 914400
width = ph.width / 914400
height = ph.height / 914400
```

Here `prs` is the opened presentation and `ph` is a placeholder on one of its layouts. Six values get the same treatment: `prs.slide_width`, `prs.slide_height`, `ph.left`, `ph.top`, `ph.width` and `ph.height`. The results are printed to two decimal places with an inch mark.